**Question:** My scATAC-seq data is cleaned up and registered with `setup_anndata`. What settings would you start with for building and training the PeakVI model, and how can I see how training went?

**Answer:** The PeakVI reference in the scvi-tools skill of Anthropic's Bio-Research plugin gives a full set of values. It creates the model with 20 latent dimensions, two encoder layers and two decoder layers. Training runs for at most 200 epochs, with early stopping turned on and a batch size of 128. To check training, it plots the `elbo_train` entry of the model's history.

```python
model = scvi.model.PEAKVI(
    adata,
    n_latent=20,      # Latent dimensions
    n_layers_encoder=2,
    n_layers_decoder=2
)

model.train(
    max_epochs=200,
    early_stopping=True,
    batch_size=128
)

model.history['elbo_train'].plot()
```

In this code, `adata` is the peak-cell matrix after quality control, binarization and peak selection.